`You have reached your specified API usage limits` is the opening of the error message that the Claude API returns, with HTTP 400, when usage reaches a spend limit that the organization set itself. A workspace limit produces a slightly longer opening:

```text
You have reached your specified workspace API usage limits
```

In both cases the message goes on to state when access resumes.